**Trimming storage by keeping only the small records**

To limit cloud storage bills, the developer of an airline-lounge finder on Claude Platform on AWS hopes to receive the short safety records and switch off the bulkier conversation copies.

Enterprise Frontier Safeguards (EFS, in beta) doesn't separate them. A single setting on the workspace's **Enterprise Frontier Safeguards** card, **Safety Case and Transcript storage**, sets where Anthropic sends both Safety Cases (identifiers and details such as status and policy categories) and Transcripts (readable prompts and responses). They go to the same bucket, and neither can be chosen without the other. Leaving the setting empty isn't an option here either: EFS requires it on Claude Platform on AWS and on Claude Models on Google Cloud (Anthropic managed). It's optional only on Claude Platform. The storage estimate should count both kinds of data.